**Getting a Plugin to load in Claude Tag sessions**

For a Plugin to load in the sessions that can use a given Claude Tag Bundle, it can be placed in that Bundle's Plugin list, because whatever the Bundle holds is loaded in those sessions. A Plugin being added must be available to the organization. The beta Claude API call that sets the list is `POST /v1/organizations/claude_tag/bundles/{bundle_id}/plugins`, known as Update Bundle Plugins.